**Looking for trouble during a code freeze**

A radio station's playlist and show-scheduling backend is frozen until pledge week ends, so nobody may commit changes. The developer still wants to learn how much work a move from Claude Sonnet 5.5 to Claude Sonnet 5.6 will be, and has started searching files by hand.

Claude can do that check and leave the files alone. The developer gives it this command:

```text
/claude-api list what breaks moving to claude-sonnet-5-6. Don't edit code.
```

The second sentence keeps the exercise to a list of what would break. Candidates include `thinking: {"type": "between_tools"}`, the `computer_20251124` tool, and schema keywords such as `nullable`. Once the freeze lifts, the Claude Sonnet 5.6 migration guide covers the updates. A station that reaches Claude through a cloud platform should first check that platform's model ID and setup.